A base model that isn't properly parametric is the most likely real-world blocker for `design-space-explore`, according to that Claude for Manufacturing skill's documentation, and it has to be detected and reported before any CAD variant is generated. One reference file is marked for loading every time, at Step 2, ahead of all generation in Autodesk Fusion. That file is `reference/parametric-check.md`.